**Console or Admin API: two routes to an EFS bucket on Google Cloud Storage**

With Enterprise Frontier Safeguards (EFS), currently in beta, a Cloud Storage bucket in your own account can keep a workspace's Sealed Safety Data, which stays unreadable to your team. You can set the bucket up through the Claude Console or through the Admin API.

**Claude Console route.** Create the bucket with Terraform, then connect it in the Console.

**Admin API route.** Register the bucket with the Admin API, create it using a Terraform file from the Claude Console, and activate it with the Admin API.

Terraform creates the bucket in both routes, and the overall sequence has three parts: checking Google Cloud organization policies, creating and testing the bucket, and using it in a workspace.

Permissions line up with those parts. If the policy check calls for a change, that change takes `roles/orgpolicy.policyAdmin` on the Google Cloud organization, a role that Project Owner lacks. On the project itself, Project Owner is sufficient. Without it, you need the full set of `roles/iam.roleAdmin`, `roles/cloudkms.admin`, `roles/serviceusage.serviceUsageAdmin` and `roles/storage.admin`.

One check comes before the first part on Claude Platform. Go to the Console's Data retention page, select **Organization** at the top, and see whether **Connect storage** lets you choose **Google Cloud Storage**. When it doesn't, talk to your Anthropic account team before touching policies or running Terraform.